Two complaints reach the maker of a grant-writing assistant. Writers who return after a ten-minute break wait noticeably for the first words, and on deadline days the account bumps against its usage ceiling. Every call to `claude-opus-5-6` resends the funder's lengthy guidelines.

The 1-hour prompt cache on the Claude Messages API addresses both. Prompt caching lets the API resume from a stored prompt prefix, for 5 minutes by default. The longer duration is a good choice when latency is important and follow-up prompts might be sent beyond 5 minutes. It also improves rate limit utilization, since cache hits are not deducted against the rate limit. The developer marks the guidelines block like this:

```json
"cache_control": {"type": "ephemeral", "ttl": "1h"}
```

The 1-hour duration carries an additional cost and is available on every platform that supports prompt caching.